**Q: I'm uploading a rubric file for Claude Managed Agents. The Files API still requires the `files-api-2025-04-14` beta header, doesn't it?**

It no longer does. Anthropic's Files API is out of beta, so as of September 2026 an upload with `POST /v1/files` works without the `files-api-2025-04-14` header. In Claude Managed Agents, that upload endpoint is used for rubric files and for inputs.

Older code that still sends `files-api-2025-04-14` keeps working, but those requests receive the older response shapes. One piece of the Files API does still need a beta header: the `scope_id` filter, used to list a session's outputs, needs `managed-agents-2026-04-01`.